**Q: My worry with an internal Q&A agent in Claude Cowork is confident guesses. What should the prompt say so engineers can trust the answers?**

Include two instructions in the prompt for your "Ask the Company" agent. First, tell Claude to cite where each answer came from, every time. Engineers trust the link more than the prose, and a citation makes the answer verifiable.

Second, tell it to name the owning team or channel when it's unsure. That gives Claude something to fall back on when it isn't confident, so the engineer gets a pointer to follow up on instead of a guess to verify. A compact wording covers both:

```
find the answer across our systems, cite the source, and tell them who to ask if you're not sure
```